**Which header parameters does the Claude API's batch listing call accept?**

List Message Batches (`GET /v1/messages/batches`) defines two, and both are optional strings: `anthropic-version` and `anthropic-workspace-id`.

A typical Claude API request sets `anthropic-version` next to the `Authorization` header that carries the API key:

```bash
curl https://api.anthropic.com/v1/messages/batches \
    -H 'anthropic-version: 2026-10-21' \
    -H "Authorization: Bearer $ANTHROPIC_API_KEY"
```

You will see `anthropic-workspace-id` in the Claude Platform on AWS form of the request, where it carries the workspace ID as `-H "anthropic-workspace-id: $ANTHROPIC_AWS_WORKSPACE_ID"`. Page size and position are set with the query parameters `limit`, `after_id` and `before_id`, not with headers.